Halfway through a nightly cleanup, a site reliability engineer's job lost its network connection while retiring an old identity provider from the company's Claude API organization. She can't tell whether the request went through, and she is drafting a lock file to stop the job from sending it twice. The lock is unnecessary. The Claude API's beta Archive Federation Issuer endpoint, `POST /v1/organizations/federation_issuers/{federation_issuer_id}/archive`, is idempotent. When the federation issuer (a registered external OIDC identity provider) is already archived, a repeat call returns the issuer with its original `archived_at` timestamp instead of a new one. Her job can resend the same request with its `org:admin` OAuth access token and read `archived_at` from the response to see when the archiving first happened.